**`max_turns` and `max_budget_usd` in the Claude Agent SDK**

`max_turns` (TypeScript: `maxTurns`) sets the maximum number of turns, a turn being one pass through the agent loop. `max_budget_usd` (TypeScript: `maxBudgetUsd`) sets the estimated spend at which the loop stops. Neither has a limit by default. When a turn reaches one of them, the Claude Agent SDK returns a `ResultMessage` whose subtype is `error_max_turns` or `error_max_budget_usd`. In Python, inside the loop over messages from `query()`:

```python
if isinstance(message, ResultMessage):
    if message.subtype == "error_max_turns":
        print(f"Stopped: {message.subtype}")
```